**Q: Is `"allowedMcpServers": []` the same as leaving the key out?**

No, the two have nearly opposite effects in Claude Code. `allowedMcpServers` is the allowlist for MCP servers, and it has three states:

- **Unset (the default):** no servers are blocked.
- **Empty array `[]`:** no servers are allowed.
- **Populated:** only servers that match an entry are allowed.

In the empty and populated states, servers that skip the allowlist check still load. Servers an administrator provides through `managedMcpServers` are one example. An empty array left in settings as a placeholder therefore blocks every configured server that the allowlist checks, so omit the key if you don't want allowlist filtering.